`catalyst-calendar`, a skill in the equity-research plugin of Anthropic's anthropics/financial-services repository, lists six trigger phrases in the description field of its SKILL.md file. They are "catalyst calendar", "upcoming events", "what's coming up", "earnings calendar", "event calendar" and "catalyst tracker". The skill builds and maintains a calendar of upcoming events, called catalysts, across the companies in a coverage universe.